# Effort and speed settings in Claude Code 2.1.316 and 2.1.317

A Claude Code session runs at an effort level, such as `xhigh`. Two releases in late 2026 changed how that level reaches the agents that help the main conversation, and how a single turn can raise it.

**Subagents with no effort named.** Version 2.1.316 (October 31, 2026) added the environment variable `CLAUDE_CODE_SUBAGENT_EFFORT`. It sets the effort level that subagents run at when nothing else names one. Subagents in that position use the variable's level instead of inheriting the session's.

**Helpers on another model.** Version 2.1.317 (November 3, 2026) addressed subagents and teammates whose model differs from the main conversation's. They stopped taking the session's effort level and began using the effort level saved for their own model, or that model's default.

**The `ultrathink` keyword.** In the terminal, `ultrathink` runs its turn at `xhigh` effort. Version 2.1.316 gave VS Code the same behavior, including the rainbow display in the chat box. That release also introduced `CLAUDE_CODE_DISABLE_ULTRATHINK`, which turns the keyword off.

**Fast mode.** The 2.1.316 release notes deprecated fast mode for Opus 4.8 as of October 30, 2026, and set its removal for November 30, 2026. After removal, a fast mode request on Opus 4.8 returns an error. It does not fall back to standard Opus 4.8. The stated way to keep the speedup was to migrate to Opus 5.5.

Running `claude --version` shows which release is installed, and therefore which of these rules apply.